"Meet Claude Duet: Your Proactive Agent for Work," Anthropic's webinar scheduled for Dec 17, 2026, had an agenda that covered what a proactive agent is and how Claude Duet differs from the Claude app. The presenters also planned to walk through how to use Claude Duet alongside other Claude products. Claude Duet is Anthropic's app in which Claude comes to the user first.